**MCPB for authentication and admin control**

An MCPB (MCP Bundle, `.mcpb`) packages a local MCP server as a Claude Desktop extension. Choose it over a remote connector, which runs on the developer's servers via HTTPS, when you need:

- authentication through existing SSO (single sign-on) and browser sessions, with no token management
- full control over authentication, authorization, and audit logs
- organization-level admin controls, such as custom uploads and allowlists